**My size check fires a new summary request on every turn**

*Once the chat passes my token threshold, each turn launches another background compaction. What's missing?*

A pending check. Background compaction (Claude API beta `compact-2026-09-04`) extends the compaction loop's size test with one condition: no compaction request is outstanding. Anthropic's Python example:

```python
conversation_tokens = response.usage.input_tokens + response.usage.output_tokens
if (
    conversation_tokens > COMPACT_AT_TOKENS
    and turn < len(QUESTIONS)
    and pending is None
):
    sent = len(history)  # then submit the request
```

Output tokens are included since the next request carries that reply as well. `COMPACT_AT_TOKENS` should sit close to your real input budget, `turn < len(QUESTIONS)` skips the final turn, and `pending` holds the in-flight future.